Last quarter, a procurement software team built a cost model for summarizing supplier agreements around Claude Opus 5.5. Now they want to run Claude Opus 5.6 (`claude-opus-5-6`) and wonder whether the spreadsheet has to be thrown away.

The rate cells can stay as they are. Claude Opus 5.6 has the same prices as Claude Opus 5.5: $4.00 USD per million input tokens and $20.00 USD per million output tokens. An estimate made for Opus 5.5 therefore works as a guide for Opus 5.6.

The token cells deserve a second look, since token counts can differ between the two models. Equal prices multiplied by different counts give a different total. Summarizing a few supplier agreements with Claude Opus 5.6 and reading each response's token counts gives the team fresh numbers for those cells.